**One shared key, one runaway bill**

Priya leads platform engineering at a logistics company where eighty developers use Claude Code through the same company credential. Last month a single engineer left a long automated refactor running and consumed a large share of the AI budget. She has been posting reminders in chat asking people to be careful.

Spend limits in the Claude apps gateway replace those reminders. They cap how much each developer can spend through the gateway in a given day, week, or month. A ceiling can target one developer, a group, or the whole organization, even though everyone shares one credential.

Priya sets the caps through the gateway's admin API, and the gateway enforces them live on inference requests. A developer who passes a cap gets `429` on following requests until an admin raises the cap, or until it resets if it's above $0.